"Save changes" in the User provisioning section of Claude or Claude Console completes the setup and triggers the initial provisioning. After selecting Just-in-time (JIT) or SCIM directory sync, an admin must hold off on clicking it until all users are assigned to the Anthropic application in the Identity Provider (IdP), because users who aren't properly assigned get deprovisioned. Where available, the admin console previews what the sync will change, including how many members will be removed. Review that preview and cancel if the count is higher than expected.